A few minutes after Claude finishes its turn in a Slack thread, the machine it was working on goes away, while the session stays. The next reply brings that same Claude Tag session back on a newly built machine, and a thread that people continue to use can go through this over and over. The thread is durable, but the computer behind it, where commands run and a task's working files sit, is not. Claude Tag calls that computer the sandbox.